At a bicycle manufacturer, the developer who built a parts-catalog search assistant is planning its enrollment in Claude Platform's beta safeguards program and needs to know whether she can handle it herself. The program is Enterprise Frontier Safeguards (EFS), and setting it up requires the Organization Admin role in the Claude Console. Unless she holds that role, the job goes to someone who does.

The admin gets access on Claude Platform by accepting the EFS terms for the organization. Acceptance also enables an Organization Admin to turn off Anthropic Human Review, and it turns on the Compliance API for the organization.

One check comes first. If the company's Anthropic account team has already given the organization access, there is no need to accept terms, and the admin moves on to adding a storage bucket.